The `thinking_tokens` count, nested under `usage.output_tokens_details` in a Claude API response, is a slice of `usage.output_tokens`. It tells how many of the billed output tokens went to thinking, Claude's reasoning before its answer.

```json
{
  "usage": {
    "input_tokens": 64,
    "output_tokens": 505,
    "output_tokens_details": {
      "thinking_tokens": 163
    }
  }
}
```

In this response the billed output is 505 tokens. Thinking accounts for 163 of them, and the other 342 were not thinking. Adding 163 to 505 would count the thinking twice.